**Rollbacks after an MCP tunnel connect token is revoked**

A rollback returns a Helm install of a Claude Enterprise MCP tunnel stack to an earlier revision, and that revision may name an earlier Kubernetes Secret for the connect token, the tunnel client's credential. Once an Owner has revoked the old token, don't roll back to any revision that names an old Secret. The Secret's name is set in the value `tunnel.connectTokenSecret`. The same rule covers installs managed with Argo CD or `kubectl apply`, including Kustomize.